A developer of a field-service app reaches Claude through several clouds: Microsoft Foundry, Amazon Bedrock and Claude Models on Google Cloud (Google managed). She plans a single script to collect records of Anthropic personnel viewing content across all three.

The feature she has in mind is Access Transparency, which emits `anthropic_access` events on the Compliance API Activity Feed, and none of her three routes produces them. It is not available on Microsoft Foundry. Amazon Bedrock and Claude Models on Google Cloud (Google managed) are not covered; they are partner-operated platforms, so she should refer to those platforms' own transparency controls.

Two similarly named surfaces differ: Claude Platform on AWS and Claude Models on Google Cloud (Anthropic managed) are covered, as is the Claude API at `api.anthropic.com`.